A robotics club's log viewer parses agent activity with a strict switch statement that throws on any unexpected value. Its author wants to label commands that are being held for sign-off. On the Claude Managed Agents (beta) event stream, a call paused by the `always_ask` permission policy, under which each call waits for approval, looks like this:

```json
{
  "type": "agent.tool_use",
  "id": "sevt_01def...",
  "name": "bash",
  "input": {"command": "pip install -r requirements.txt"},
  "evaluated_permission": "ask",
  "evaluation": {"type": "always_ask"},
  "processed_at": "2026-03-25T14:01:45Z"
}
```

`evaluated_permission` gives the outcome, and the `type` inside `evaluation` names the policy behind it. The strict switch needs a fallback branch: clients should tolerate an `evaluation` `type` they don't recognize, and likewise an unfamiliar `reason_code`, the value that the `auto` policy records with an `ask` or `deny` outcome.